**Q: A colleague told me REVIEW.md only affects reviews on pull requests and is ignored when I run `/code-review` on my machine. True?**

That doesn't hold for Claude Code v2.1.333 or later. In those versions, the local `/code-review` command also follows the `REVIEW.md` at your repository's root. `REVIEW.md` is the file of review-only instructions, where a team states what it wants flagged, at what severity, and what to skip.

If your local runs don't seem to follow those instructions, confirm that you have v2.1.333 or later and that the file is at the repository root. This answer covers the root file only. Don't assume from it how the local command treats a `REVIEW.md` in a subdirectory.